**Decision guide: does X Ads by Markifact fit the job?**

An advertiser who is considering X Ads by Markifact, a plugin listed in the Claude marketplace, can check the job against four questions. The answers come from the plugin's listing, which credits the work to a component called Markifact's X Ads (Twitter Ads) MCP.

1. **Is the advertising on X?** The plugin is for X Ads (Twitter Ads). It lets users create those ads, manage them and report on them in Claude.

2. **Does something new need to be built?** According to the listing, the MCP builds campaigns and ad groups as well as the ads themselves. A plan that calls for text, image, video or carousel ads falls within the four formats that the listing names.

3. **Is the task about adjusting or reviewing advertising?** The listing says the MCP handles budgets, targeting and audiences, and that it pulls reports. Changing a budget, revising targeting or fetching a report on X Ads all match that description.

4. **Will the user be there to approve changes?** The listing states that every change waits for the user's approval. That covers building, such as a new ad group or video ad, and it covers management, such as an edit to an audience. An advertiser using X Ads by Markifact should therefore plan to approve each change that the MCP is asked to make.